# How to write a self-contained Ruby script for an Agent Skill

An Agent Skill is a folder with a `SKILL.md` file of instructions, and it can bundle executable code in a `scripts/` directory. A Ruby script there can list the gems it needs inside the file itself, so the agent runs it with one command and needs no separate manifest or install step.

**1. Declare the gems inline.** Bundler has shipped with Ruby since version 2.6. Require `bundler/inline` and open a `gemfile` block in `scripts/extract.rb`:

```ruby
require 'bundler/inline'

gemfile do
  source 'https://rubygems.org'
  gem 'nokogiri', '~> 1.16'
end

html = '<html><body><h1>Welcome</h1><p class="info">This is a test.</p></body></html>'
doc = Nokogiri::HTML(html)
puts doc.at_css('p.info').text
```

**2. Pin each version.** This approach has no lockfile, so write the version constraint on the `gem` line, as `'~> 1.16'` does above.

**3. Run it.**

```bash
ruby scripts/extract.rb
```

**4. Check the surroundings.** A `Gemfile` that already exists in the working directory, or a `BUNDLE_GEMFILE` environment variable, can interfere with the inline declaration.

**5. Plan what the script prints.** An agent that runs the script chooses its next step by reading stdout and stderr, which is why a few design choices make a script much easier for it to use. As the script grows, keep the two streams apart. Structured data belongs on stdout. Progress messages, warnings and other diagnostics belong on stderr. With that split the agent captures clean output that it can parse, and the diagnostic text is still there if it is needed.